Python SDK 0.116.0 and TypeScript SDK 0.110.0 were among the Claude SDK releases that, as of July 2, 2026, sent the `agent-memory-2026-07-22` beta header on every Claude Managed Agents memory store call. They did so instead of sending `managed-agents-2026-04-01`. The same change shipped in Go 1.56.0, Java 2.48.0, Ruby 1.55.0, PHP 0.36.0, C# 12.35.0, and CLI 1.16.0. Code that passes `betas` explicitly on those calls needed the old value replaced, since both headers together return a `400` error.